**Organization plugin sync on claude.ai**

Organization plugin sync lets an organization distribute its own plugins from a Git repository hosted on GitHub or GitLab. An Owner syncs the repository that holds the plugins to the **Plugins & skills** page in **Organization settings**, a page that may instead be named **Plugins**. After that, members see the plugins under **Customize > Plugins**, with whatever availability the organization has set. A member whose sidebar shows **Plugins** in place of **Customize** looks under **Plugins** instead.